**Q: I've been burned before by SDK updates breaking an app in odd places. How should I structure a Zoom Contact Center integration so it copes better with changes?**

Three defensive design practices appear in the Contact Center versioning reference of the partner-built Zoom plugin, which lives in Anthropic's knowledge-work-plugins repository. First, feature-detect methods and events before calling them, which means checking that they exist in the SDK you are running. Second, keep adapters between your domain model, the application's own representation of its data, and the SDK payloads. Third, avoid hard-coding assumptions about optional fields. The same reference lists drift patterns that integrations face, including API shape drift between docs and generated references and event naming differences between product surfaces.